**The deny response in the Configuration-Driven Hooks example**

The example script for Configuration-Driven Hooks, Pattern 10 in the plugin-dev hook-development reference, denies an operation when the content is larger than the configured size limit. It does so in two steps: it writes a JSON object with a `decision` of `deny` and a `reason` to stderr using `>&2`, and then it ends with `exit 2`. This branch of the Claude Code hook is reached only when strict mode is on.

```bash
if [ "$file_size" -gt "$max_file_size" ]; then
  echo '{"decision": "deny", "reason": "File exceeds configured size limit"}' >&2
  exit 2
fi
```